`ANTHROPIC_API_KEY`, `ANTHROPIC_AUTH_TOKEN` and a profile created by `ant auth login` are the credential sources that the Claude API TypeScript client resolves from the environment. An argument-free `new Anthropic()` picks up one of them, so no key has to appear in the code. That form is preferred for local development. The `apiKey` option exists only for cases where a specific key must be injected, and keys should not be hardcoded.

```typescript
// Preferred: credentials from the environment
const client = new Anthropic();

// Only when a specific key must be injected:
// const client = new Anthropic({ apiKey: "your-api-key" });
```